Sign or skip? The engineering lead at a board game publisher, whose designers use a Claude rules-checking tool on Claude Platform, has Anthropic's approval and is inclined to accept whatever agreement appears, just to be safe.

The decision should follow from what the publisher will use. The Enterprise Frontier Safeguards (EFS) terms must be accepted to use EFS, which is in beta, or Enterprise Data Controls, and the company can't undo acceptance itself. They aren't needed for the data retention exemption, which lets an organization that already has Legacy zero data retention (Legacy ZDR) use supported Covered Models, the models that require data retention, under Legacy ZDR. Eligible organizations marked **Internal use** receive that exemption whether or not the terms are accepted. If the exemption is all the publisher needs, it can finish without the terms and accept them later.